Someone browsing the Claude marketplace on claude.com for a plugin that deals with finances across countries will come across the tagline "Manage global finances". That line belongs to the Airwallex plugin. In the words of its marketplace entry, the plugin's purpose is to "Bring Airwallex's global financial capabilities to Claude", and the entry goes on to list the plugin's tools by name.